**Q: I've wired cursor pagination into plenty of list endpoints. For activity summaries I never seem to get a cursor back, even over long date ranges. Am I losing days?**

You are getting everything. In the Get Activity Summaries response (`GET /v1/organizations/analytics/summaries`, Claude Enterprise), `next_page` is a string or null: an opaque cursor for the next page, or null if there are no more results. It is currently always null, because the day series, at most 366 entries, is returned in full in one page. For the same reason there is never a cursor to send in the `page` query parameter, and `limit` does not yet shorten the series.